To try out a protected Zoom API route backed by a Redis token cache, call `curl "$API_BASE_URL/api/users"` with `API_BASE_URL="http://YOUR_API_HOST:8080"` set beforehand. Two things are launched first: Redis, with `docker run -d -p 6379:6379 redis`, and then the application, with `npm start`. These commands form the testing procedure of "S2S OAuth with Redis Caching (Production Pattern)", the Server-to-Server OAuth example that ships in the oauth skill of the partner-built Zoom plugin in anthropics/knowledge-work-plugins.